Registering an OAuth app is how a product gets its client ID for signing in with Claude, the beta Claude Platform feature that lets people use their Claude account as a login. A developer registers only one. That app is used by the developer's connector in Claude and also by the developer's own product, whether the product is an app or a website.